The Anthropic Python SDK is typed with the documented Claude API in mind, which makes that API convenient to call. The types do not confine you to it. Undocumented endpoints are reachable through `client.get`, `client.post`, and other HTTP verbs. Undocumented parameters go through `extra_query`, `extra_body`, and `extra_headers`, which override documented parameters of the same name and should carry only trusted data. Undocumented response properties can be read as extra fields on the response.